"Model deprecations" is the title of a Claude Platform documentation page that covers every Claude model. For each one it gives the lifecycle status and the retirement commitment. Claude Haiku 4.5 serves as an example: its status is Active (legacy), and the commitment is that retirement comes not sooner than October 15, 2026. The model is still available, although Anthropic suggests that developers consider migrating to Claude Haiku 5.5, the current Haiku model.